**Setting up a company-specific plugin in Cowork**

An admin who wants a plugin fitted to their company has two starting points in Cowork: a starter template, or a blank build from scratch. Either way, Claude walks the admin through setup with questions that tailor the skills, commands, and connectors (MCPs) to that business. Anthropic placed this work, along with a single view of plugins, skills, and connectors, in one menu launched on February 24, 2026, and named it "Customize."